**How the assistant-ui app sources its threads and messages**

`managed-agents/assistant-ui`, the spreadsheet analyst sample in `anthropics/claude-quickstarts`, derives its chat interface from Claude Managed Agents (beta) data in two ways. The thread list consists of sessions, which are running agent instances within an environment. The content of a conversation comes from the session event log, which one reducer turns into messages and tool cards. The chat itself is assembled from assistant-ui primitives.